Reviews on Amara's mobile team are uneven. One engineer reads the code and forgets the docs, and another approves without looking at the build. As engineering lead, she wants every review to cover the same ground.

The example PR review slash command for Claude Code in the command-development skill's `advanced-workflows.md` reference (plugin-dev plugin) lays a review out in four steps:

1. Fetch PR details.
2. Review files: check code quality, verify tests exist, review documentation.
3. Run checks: all tests passing, no merge conflicts, CI/CD successful.
4. Provide feedback: issues found (critical/minor), suggestions for improvement, an approval recommendation.

It closes on a decision point, where the user picks what happens next:

```markdown
Would you like to:
1. Approve PR
2. Request changes
3. Leave comments only

Reply with your choice and I'll help complete the action.
```

Amara's reviewers therefore make the final call themselves.